**Config key for the AWS region in Claude Desktop's Bedrock setup? And which app version added it?**

The key is `inferenceBedrockRegion`. In Claude Desktop on 3P (third-party inference), it is a string that sets the AWS region for the Bedrock runtime endpoint, and it has been available since version 1.2581.0. A typical value is `us-east-1`. In the in-app configuration window it's the **AWS region** field. It is also one of the three `inferenceBedrock*` keys that apply to the Amazon Bedrock Mantle provider, alongside `inferenceBedrockBearerToken` and `inferenceBedrockBaseUrl`.